**Q: Is it fine to just export my Claude Platform on AWS workspace key globally so Claude Code always finds it?**

There is a tidier option. A workspace API key for Claude Platform on AWS is a long-lived secret, so handle it with the care you give any other production credential. The `env` block of the Claude Code user settings file offers a convenient place for it: setting `ANTHROPIC_AWS_API_KEY` there scopes the key to your machine without a global export. Keep in mind that once the key is set, it takes precedence over SigV4 signing, and Claude Code ignores the AWS credentials in your environment.